The draft-content skill in Anthropic's marketing plugin (anthropics/knowledge-work-plugins on GitHub) sets out a structure for blog posts. Claude is to offer 2-3 headline options and open with an introduction containing a hook, which can be a question, statistic, bold statement or story. The body has 3-5 organized sections with descriptive subheadings, each with supporting points, examples or data references, and the conclusion includes a clear call to action. For SEO, Claude suggests a primary keyword, includes it in the headline and first paragraph, and uses related keywords in subheadings.